Something green and shield-shaped is crawling on a community gardener's beans, and written descriptions of insects aren't helping him name it. Image results in Claude's web search suit this problem, because Claude can help identify a plant, insect or object by searching for visual matches and displaying them in the conversation.

With web search enabled on a supported model such as Sonnet 5.5, he can also ask Claude to show what a recipe looks like before he starts cooking, to find photos of a product he's considering, or to compare what similar items look like side by side. No separate image setting exists. He clicks the "+" button in the lower left corner of the chat window and selects "Web search" (the new Claude experience has no toggle). The images come from results powered by Bing, each with a source link.